A support agent should bring in their manager when a customer threatens to cancel or significantly downsell, asks for an exception to policy beyond the agent's authority, or wants to speak directly with leadership. The same applies when an issue has stayed open past what the service level agreement (SLA) allows, or when the agent's own mistake needs senior help to fix. These manager-escalation triggers are set out in `/draft-response`, a skill in the customer-support plugin of Anthropic's knowledge-work-plugins repository.